Claude Code's extensions form a layer on top of the core agentic loop, building on the foundation of the built-in tools. Skills extend what Claude knows. MCP connects Claude Code to external services. Hooks automate workflows. Subagents take on tasks that are offloaded to them. Claude in Chrome is a further extension that a user can configure, and it provides browser interaction.